To adjust API request timeouts in Claude Code v2.1.186 or later, set `API_TIMEOUT_MS`, and look to `CLAUDE_STREAM_FIRST_BYTE_TIMEOUT_MS` for the response-header phase of a streaming request. Earlier versions had a separate timeout covering the connect, TLS, and response-header phase of streaming API requests. That variable, `CLAUDE_CODE_CONNECT_TIMEOUT_MS`, was removed in v2.1.186, so a leftover entry for it in a shell profile or settings file does nothing.

```json
{
  "env": {
    "API_TIMEOUT_MS": "1200000"
  }
}
```